**CMEK setup policy and its workspace reach**

Anthropic's customer-managed encryption key (CMEK) setup for AWS KMS produces a key policy that applies to the whole Anthropic organization, so any workspace in it may use the key. Narrowing this is optional. An added condition names the permitted workspaces by compartment ID, the per-workspace value shown in the Claude Console, and a workspace missing from that list is unable to use the key. In an organization with three workspaces where two are listed, the third has no use of the key.